The Claude for Manufacturing plugin from Anthropic contains 17 skills, which cover sales, quality, operations, supply chain, design and setup. Some of the skills handle a single task. Others run several tasks in order, so that Claude can carry a job through several steps until a person needs to review it. Anthropic calls the skills a starting point that organizations can build on to fit their specific operations. At the November 12, 2026 launch, it said that it planned to add new manufacturing skills over time.